**Is there a cap on how many memories fit in one store, and does the whole store lock up when it's reached?**

The cap is 10,000 memories per store in Claude Managed Agents (beta), and reaching it blocks new memories only. Two kinds of write fail at that point: your own `POST /v1/memory_stores/{memory_store_id}/memories` calls (`client.beta.memory_stores.memories.create()` in Python) and the agent's file writes to unmapped paths, that is, paths with no existing memory behind them.

The store doesn't lock up. Memories already in it can still be read and edited. To recover, delete stale or redundant memories, or attach a fresh store for new content, since every store has its own 10,000-memory limit.